**Q: Could someone show me a before-and-after of Claude pulling sales lead details out of an email? I learn best from concrete input and output.**

Use structured outputs, which hold Claude's reply to a JSON schema passed in `output_config.format`. Suppose the prompt to `claude-opus-5-6` asks for the key information in this email: "John Smith (john@example.com) is interested in our Enterprise plan and wants to schedule a demo for next Tuesday at 2pm." The schema defines three strings (`name`, `email`, `plan_interest`) and one boolean (`demo_requested`), lists all four in `required`, and sets `additionalProperties` to `false`. The response's text content block then holds JSON like this:

```json
{
  "name": "John Smith",
  "email": "john@example.com",
  "plan_interest": "Enterprise",
  "demo_requested": true
}
```